**Sonnet 5.6 streams no summary while it reasons. What can I show users?**

*Q: We moved to Claude Sonnet 5.6 on the Claude API with `"display": "summarized"`. The summary text appears only after a gap. Did I break the stream loop?*

A: That gap is expected. On Claude Sonnet 5.6, and likewise on Claude Opus 5.6, the thinking summary arrives after the reasoning ends rather than during it. Code that prints `thinking_delta` events, the deltas that carry summary text, therefore prints the summary after a pause. To give users some status during that pause, use thinking titles. Keep in mind too that Claude can skip thinking altogether, in which case the stream starts with the answer text and no summary appears.